**Q: When I send events to Claude Managed Agents with the Ruby SDK I write `type: "user.message"` as a string. I assume incoming event types are strings too, so can I pattern-match on `in "agent.message"`?**

A: No. On events you receive through the beta sessions API, `.type` is a Symbol, so a string pattern won't match. Write `:"agent.message"`, with the colon in front of the quotes. The usual loop is a `case event.type` with one `in` pattern per type you handle, plus an `else` branch that ignores all the other event types:

```ruby
stream = client.beta.sessions.events.stream_events(session.id)

stream.each do |event|
  case event.type
  in :"agent.message"
    event.content.each { |block| print block.text }
  in :"session.status_terminated"
    break
  else
    # ignore other event types
  end
end
```